**I've been looking at Screen Browser in the Claude marketplace, and it sounds handy, but I'm no writer. I assume I have to draft the script myself and upload it before it records anything?**

No, the Screen Browser listing gives the scriptwriting to your AI. Your part is to supply the starting material, in one of two ways: give your AI the address of your web app, or let it read your code. From there the work is split. The AI writes the script, and Screen Browser records the video and hands it back to you. In the listing's words, "it writes the script, Screen Browser records the video and hands it back."